**Q: New to Claude Cowork. I typed "Summarize what's happening with the pricing project." How should I ask for research or Slack triage instead?**

Anthropic's Claude Cowork Product Guide lists that exact prompt as less effective, along with "Find anything important in Slack." Its illustrative effective versions name the folders, channels or senders to read, set a time window, say what to surface, and say what to skip. For research: "Read the docs in my Drive folder 'Pricing 2026' and the last two weeks of #pricing-wg in Slack. Summarize where we've landed on the enterprise tier debate and what's still open. Skip anything older than April 1." The inbox example checks #eng-leads, #exec-staff and DMs from Priya or Marcus over 72 hours, surfaces @-mentions, urgent tags and pending decisions, and ignores standups and bot posts.